**/performance-report**

`/performance-report` is a skill that ships with the Marketing plugin for Claude Cowork. It builds a marketing performance report containing key metrics, trend analysis, wins and misses, and prioritized recommendations. Along with the plugin's other performance-reporting skills, it comes already structured to compare spend, reach, and conversion across platforms and to write the readout, which makes it a starting point for an ad performance recap.